**Review of a draft explainer about Claude**

A writer submitted this paragraph for a team newsletter:

> "Claude is a transformer. The transformer is the dataset that taught it everything in one round of training."

The reviewer left three comments.

**Comment 1: name the category.** The opening sentence should tell readers what kind of system Claude is. Claude is a large language model, or LLM, and that is the term to use.

**Comment 2: the transformer is not a dataset.** The transformer architecture is an algorithmic breakthrough. It helped make large language models like Claude possible, but calling it data puts it in the wrong category.

**Comment 3: learning is described too narrowly.** "One round of training" leaves something out. Large language models like Claude learn through pre-training and through fine-tuning, so the paragraph should name both.

The revised paragraph read:

> "Claude is a large language model (LLM). The transformer architecture, an algorithmic breakthrough, helped make models of this kind possible. Such models learn through pre-training and fine-tuning."

For background before the next draft, the reviewer pointed the writer to the video in Claude Academy's "Generative AI fundamentals" lesson. That video explains how LLMs like Claude work and how pre-training and fine-tuning let them learn. It also discusses context windows and emergent capabilities, two concepts that the newsletter could take up in a later issue.